Apps that lack a native connector can still be linked to Claude for Small Business through Zapier, according to a partner statement in Anthropic's announcement of new integrations. For outbound sales, another partner says prospects are found, scored against the business's best customers, and paired with advice on what to lead with, and the owner chooses who gets contacted. That integration is Clay. A third statement concerns incoming leads, each of which is answered, followed up, and logged to the CRM (customer relationship management system) with HubSpot.